**`predefined_agents` entry shapes in the Anthropic Terraform provider**

`subagents.enabled.predefined_agents` and `workflows.enabled.predefined_agents` are lists inside an agent's `multiagent_20261001` settings in the Anthropic Terraform provider. The first lists the agents that the agent can delegate to, and the second lists the agents that a workflow can use. An entry that names an agent has the shape `{ agent = { id = ..., version = ... } }`. A `{ self = {} }` entry lets the agent delegate to copies of itself.

```hcl
multiagent = {
  multiagent_20261001 = {
    subagents = {
      enabled = {
        predefined_agents = [
          { agent = { id = anthropic_beta_agent.researcher.id, version = anthropic_beta_agent.researcher.version } },
          { self = {} },
        ]
      }
    }
  }
}
```